**A tutorial tells me to run `/agents` in Claude Code and follow the wizard to make a subagent. I can't find any wizard. What now?**

The tutorial is out of date. Claude Code 2.1.198 removed the `/agents` wizard on July 1, 2026, and named two replacements for creating or managing subagents.

The first is to ask Claude in plain language, for example:

```
Create a subagent that reviews my test files for missing edge cases.
```

The second is to edit the `.claude/agents/` directory directly. Both routes cover creating new subagents and managing existing ones, so choose the conversation if you want Claude to do the work, or the directory if you prefer making the edits yourself.